A developer who moves between official Model Context Protocol (MCP) SDKs in different languages should find a coherent experience, even though every SDK follows the idioms of its language. Delivering that requires SDKs that agree with one another, conform to the specification, and keep up with it. The body charged with this job is the MCP SDK Working Group. Rollout of new protocol versions across languages is coordinated there, the SDK Tiering System falls under its governance, and shared design patterns come from it where sensible.